A school supplies distributor's developer keeps asking an administrator for screenshots of the reporting categories defined in Claude Enterprise. A short Python script can fetch them directly.

Those categories are tag keys, such as `cost_code`, from the project tags beta. With the Anthropic Python SDK and an Enterprise Admin API key stored in the `ANTHROPIC_API_KEY` environment variable, the listing looks like this:

```python
client = anthropic.Anthropic()

for tag_key in client.beta.organization.apps.project_tag_keys.list():
    print(f"{tag_key.key}: {tag_key.id}")
```

The request returns the organization's active tag keys, newest first, so a category created yesterday prints before one from last month. A response holds up to 20 tag keys unless more are requested. The key needs the `read:project_tags` scope, and the latest SDK sends the `ce-project-tags-2026-10-09` beta header on its own.